Get Bundle Repositories is the Claude Tag endpoint in Anthropic's beta organization API that returns the GitHub repositories a Bundle grants Claude write access or read-only access to, identified by their current names.

```
GET /v1/organizations/claude_tag/bundles/{bundle_id}/repositories
```

Two kinds of access are not returned: access to a personal account's repositories, and access that Claude's GitHub App cannot use now.